**Q: Can I set effort to "xhigh" in the Python Agent SDK? What happens if the model isn't Opus 4.7?**

Yes. Version 0.1.74 of the Claude Agent SDK for Python added `"xhigh"` to the `effort` Literal on both `ClaudeAgentOptions` and `AgentDefinition`, so type checkers accept it in either place.

```python
from claude_agent_sdk import ClaudeAgentOptions

options = ClaudeAgentOptions(effort="xhigh")
```

At that release, `"xhigh"` was described as a level specific to Opus 4.7 that falls back to `high` on other models. Under that behavior, choosing `"xhigh"` with a model other than Opus 4.7 gave you `high` effort rather than the extra level.